Tomasz builds internal tools for a call center. He is making the screen where support staff view a caller's shared browser, and he wonders whether to hand each staff member a token at the start of the shift or at some later point.

For Zoom Cobrowse, the "Two Roles Pattern" guide in the Zoom plugin (Anthropic's knowledge-work-plugins repository) places it later. The agent token, marked `role_type=2`, is created after PIN validation. It is the last of the three objects that most real implementations create, following the server-side session record and the customer token.

Once issued, the agent token is used to load the agent desk iframe or a custom agent UI, so Tomasz can take either route for his screen. The guide's recommended endpoint for this step is `POST /api/agent/connect`, which validates the PIN and issues the agent token.